**Case study: two sessions, one `/workspace`**

A team runs Claude Managed Agents (beta) on a self-hosted worker, using Anthropic's sample Python webhook handler. Their agent writes a report to `/workspace/summary.md`. Two sessions start moments apart, each producing its own `session.status_run_started` delivery, and one session later finds the other's text in the file.

The explanation is in how the handler runs a claimed work item. Here `client` is the `anthropic.AsyncAnthropic` client and `work` is an item claimed from the queue:

```python
await client.beta.environments.work.worker(workdir="/workspace").handle_item(
    work_id=work.id,
    environment_id=environment_id,
    session_id=work.data.id,
    environment_key=environment_key,
    work_secret=work.secret,
)
```

The values `work.id`, `work.data.id`, and `work.secret` change from item to item. The `workdir` does not. It names the single directory that the team created on the handler host before launch and made writable for the handler's user, a step that must happen before the handler starts.

Two properties of the sample combine here. Every claimed item executes in the same process, and items from separate webhook deliveries execute at the same time. Concurrent sessions therefore see one filesystem.

The team then checks memory stores, because `/mnt/memory` is shared just as `/workspace` is. Passing `work_secret` is what allows `handle_item()` to mount a session's stores, and each session has its own secret, but the sessions still run on a common filesystem. Any sessions that attach the same memory store need isolation planned for them under this handler.

For the report agent, the team weighs the other answer to the question of where sessions run. With a sandbox per session, a poller launches a fresh sandbox for each claimed session, which gives a fresh filesystem, resource limits, or per-session network controls. The `ant` CLI and the Python, TypeScript, and Go SDKs all support that pattern.